A sales systems administrator is asked to get a new Claude plugin working for the team by Monday, including pushing contacts into sequences and reporting on closed deals. He needs to know what has to be in place first.

The Common Room plugin has one basic requirement: the Common Room MCP server, at `mcp.commonroom.io/mcp`, must be connected and authenticated, because it is the primary data source for all plugin functionality.

Two features need more. Sequence enrollment, call lists and CRM export stay unavailable until a workspace admin turns them on under Settings → OAuth clients → Allowed actions. The `roi-attribution` skill, which ties sales outcomes to rep activity, needs Salesforce opportunities mapped into Common Room. His checklist is therefore the server connection, the allowed actions and the opportunity mapping.